An estate administrator ends her week with three chores: correct a stock figure after a count, approve an order that the buyer has prepared, and sign off the jobs the field teams completed. She wants to know whether Claude has a specific tool for each one.

The agri-mcp.tcit.cl connector for AGRI, a cloud farm-management platform, lists three tools that match:

- `agri_adjust_inventory` is for adjusting stock.
- `agri_authorize_purchase_order` is for authorizing purchase orders.
- `agri_confirm_tasks` is for confirming tasks.

She asks Claude for the stock correction, the authorization and the confirmation, and Claude works directly inside her AGRI environment. The connector requires an AGRI account, and these tools, like its other actions, run with the permissions of the connected user and stay scoped to that user's tenant.